**"Build an MCP client" tutorial (Model Context Protocol docs, version 2026-07-28)**

"Build an MCP client" is the Model Context Protocol (MCP) tutorial for writing the client side of an MCP connection. It walks through building a chatbot powered by a large language model (LLM) that connects to MCP servers. The resulting client can integrate with all MCP servers. Working through the companion tutorial, "Build an MCP Server", beforehand is helpful, because it shows how clients and servers communicate with each other.